**What does Pulpit AI actually do?**

Pulpit AI is a tool for pastors and church teams who want to communicate with and reach their congregation and local community. A pastor uploads a sermon, and the tool quickly returns 20+ pieces of content made from that one message. Anthropic's customer case study lists Pulpit AI as a small company in North America that builds on the Claude Platform, so Claude is the language model behind that work. The case study frames the 20+ pieces as a way to increase a sermon's reach and engagement.